After a Claude API call returns in Java, the next step is often to show the answer on the console. With the Anthropic Java SDK, that involves visiting each content block of the returned `Message`, checking whether a text block is present, and printing its text. The calls are `content()`, `forEach`, `text()` and `ifPresent`. This version uses `System.out.println`, which suits JDKs older than 25, where it replaces `IO.println`.

```java
Message message = client.messages().create(params);

message.content().forEach(contentBlock ->
    contentBlock.text().ifPresent(textBlock -> System.out.println(textBlock.text())));
```